`traces.max_content_bytes` depends on `traces.content_mode` in the Anthropic Terraform provider's `anthropic_beta_telemetry_destination` data source. The first is the most bytes of content one exported span can contain; the second says what the spans contain. A destination whose `content_mode` is `metadata_only` keeps its `max_content_bytes` value, but the value applies only once `content_mode` is `content`.